The Data Agent Kit Starter Pack plugin, according to its listing in the Claude marketplace, "acts as an expert assistant." A user directs it by writing natural language prompts in whichever coding agent they prefer. The listing names data engineers and database practitioners on Google Cloud as the audience, and the prompts are meant for tasks such as designing data pipelines or writing notebooks.